Oleg leaves Claude Code working on long test-repair jobs while he does other things. Sometimes he returns to find that the turn stopped an hour ago on a rate limit, and other times he wishes a script had run right after the conversation was compacted.

Claude Code added a hook event for each of those moments. `PostCompact`, added in 2.1.76 (March 14, 2026), fires after compaction completes. `StopFailure`, added in 2.1.78 (March 17, 2026), fires when a turn ends because of an API error, such as a rate limit or an authentication failure.

Oleg attaches his alert script to `StopFailure` so that he hears about a failed turn, and attaches his follow-up script to `PostCompact`. To use both events he needs version 2.1.78 or later, which `claude --version` will confirm.